**My understanding is that Gamma hooks straight into Claude, so a chat can end in a finished deck. Is that right?**

Yes, that matches how the product is presented. Gamma, the visual communication platform sold through the Claude Marketplace, is connected natively to Claude. Its listing says that with this connection "teams can go from conversation to a client-ready deck in one motion." The idea is that the discussion a team has with Claude leads directly to a presentation made by Gamma. The words "client-ready" and "in one motion" belong to the listing and express its claim about what the native connection makes possible.